**Why a newly added repository is reviewed at every push**

A repository that gets billed Code Review on each push right after being added, without any prompt having appeared, is following the default for a Claude organization that already had repositories listed. The dialog asking what Claude should do is skipped in that case. This matters to admins adding repositories on the Claude Ship page for PR Steward, Claude's feature for pushing fixes to pull requests. They can adjust the review timing or switch Code Review off for the repository.